**Q: Emergent was an app builder from the very start, wasn't it?**

No. Mukund Jha, CEO and co-founder of Emergent, says in Anthropic's case study, "We've had three lives," and the first of them was in testing. The company initially built an AI-powered QA (quality assurance) testing product. Its agents could navigate web applications, understand interfaces and verify functionality. The change came on day one of Y Combinator, when the team realized that an AI able to understand applications well enough to test them could also build them. Emergent pivoted immediately, and it later became a platform of autonomous coding agents built with Claude.